**Q: My backend endpoint should return whatever Claude produces as the JSON body. Which Claude Platform feature fits that?**

Use structured outputs. This is the feature for cases where Claude's answer needs the format of an API response, meaning a JSON body that matches a schema and is ready to serve from an API. You describe the body as a JSON schema, send the schema with the request, and Claude's response follows it. A typical example is a body with four top-level fields: `status`, `data`, `errors` and `metadata`. In the Anthropic Python SDK, you would model those fields in a Pydantic class, pass that class as `output_format` to `client.messages.parse()` with a supported model such as `claude-opus-5-6`, and read the result from `response.parsed_output`.